The Parallel plugin for Claude splits its features by whether the user has signed in. Web search and page reading work with no account at all. Deep research with citations is different: the plugin's listing says "Sign in for deep research with citations," so that feature is available only after signing in.